**Q: Raw Claude API request in Python, no Anthropic SDK. Which OpenTelemetry helper puts my current span into the headers, and what else goes in that dict?**

Use `TraceContextTextMapPropagator`, imported from `opentelemetry.trace.propagation.tracecontext`. Its `inject(headers)` method adds a `traceparent` header for the active span to the dict you pass, and that header connects the API's spans to your trace. In this example the dict already holds `x-api-key`, `anthropic-version` set to `2026-10-21`, and `content-type` set to `application/json`.

```python
import os

from opentelemetry.trace.propagation.tracecontext import TraceContextTextMapPropagator

headers = {
    "x-api-key": os.environ["ANTHROPIC_API_KEY"],
    "anthropic-version": "2026-10-21",
    "content-type": "application/json",
}
TraceContextTextMapPropagator().inject(headers)
```

Send the request with this same `headers` dict.